**Q: Which Claude models can I use with the SDK tool runner?**

The tool runner, the beta helper in the Claude SDKs that runs your tools and manages the tool-use loop, supports twenty models. Grouped by family, the model IDs are:

- Fable: `claude-fable-5-2`, `claude-fable-5-1`, `claude-fable-5`
- Mythos: `claude-mythos-5-2`, `claude-mythos-5-1`, `claude-mythos-5`, `claude-mythos-preview`
- Opus: `claude-opus-5-6`, `claude-opus-5-5`, `claude-opus-5`, `claude-opus-4-8`, `claude-opus-4-7`, `claude-opus-4-6`, `claude-opus-4-5-20251101`
- Sonnet: `claude-sonnet-5-6`, `claude-sonnet-5-5`, `claude-sonnet-5`, `claude-sonnet-4-6`
- Haiku: `claude-haiku-5-5`, `claude-haiku-4-5-20251001`

Two of those IDs carry a date suffix: `claude-opus-4-5-20251101` and `claude-haiku-4-5-20251001`.